**Is thinking from before an edit gone for good?**

*Yesterday our code tweaked an early message in some Claude Haiku 5.5 conversations (Claude API), and we got "bound to a different conversation" errors. I assume that older reasoning is permanently dead.*

It's recoverable. Preserved thinking's prefix check compares the content ahead of each thinking block, so if you restore what your code changed, the blocks from before the edit are valid again. For a recent change, undoing it is a real alternative fix.

The catch is the thinking Claude produced since the edit: after the undo, those blocks are the ones that fail. Either remove them from the history, or keep sending `thinking.block_binding.prefix_mismatch_behavior` as `"drop_block"` with the beta header `anthropic-beta: thinking-binding-controls-2026-08-01` so the API drops them.